**Q: I assumed any real decision in the MCP project has to go up to the Core Maintainers. Should I send them my question to be safe?**

Usually not. The Model Context Protocol (MCP) project makes each decision at the lowest level that owns the matter, and records it in writing. Day-to-day decisions belong to Maintainers (stewards of a named area), WG Leads (working group leads) and IG Facilitators (interest group facilitators), each within their own scope.

Escalation is meant for three situations only: you are blocked, the decision has project-wide effect, or a documented project process requires it. If none of these applies, take the question to the Maintainer, WG Lead or IG Facilitator whose scope covers it.